**`server_tool_use` without a result block: how to reply**

A `server_tool_use` block that lacks a result block marks a server tool call (one run by the Claude API rather than by your code) that is still incomplete. If it appears in an assistant turn together with client `tool_use` blocks, the `user` reply may hold nothing except `tool_result` blocks. Adding text after those results ends the turn early. Where Claude called the server tool directly, the request goes on to fail with a 400 error naming the unresolved server tool.